Rachel has two children, a job and a long commute. When she set up the Law Student plugin from Anthropic's claude-for-legal repository, she entered a hopeful number of study hours during the cold-start interview, the plugin's first-run setup.

The plugin's `study-plan` skill does not take that number as settled. It forces a life-context sanity check: after she states her weekly hours, it has Claude ask about job, family, commute and anything else meaningful in her week, wait for the answer, and rate the load as realistic, tight or unsustainable. The check runs even if target hours were captured at cold-start, because the profile records what the student said and the check tests whether it is sustainable.

If the check produces a lower number, the plan uses the lower number and notes the adjustment in the `confidence_flags` block.